A command line tool's (CLI's) saved sign-in sets the limits of what Claude can do through it. If a room booking CLI is signed in as an admin who can cancel any booking, Claude can cancel any booking as well. Claude Code is able to run commands on its own, so sign the CLI in with an account limited to what Claude needs.